design-space-explore, a skill in the Claude for Manufacturing plugin, generates variants by applying each confirmed parameter set to the engineer's existing CAD model. After each one it verifies that the model regenerated without error. The sequence it follows, consisting of open, save-as-new, apply and untouched-check, is written in `reference/adapt-prior-model.md`. The `rfq-to-quote` skill uses the same mechanism to adapt a prior part's model.